Four days, then 12 weeks, then a final assessment: this is the sequence an engineer goes through to earn Anthropic's Claude Frontier Deployed Engineer badge. Anthropic calls the three stages the intensive, the residency and the credential, and participants complete them in that order. Together they make up the Frontier Deployed Engineer Residency in Claude Frontier Academy.